`low` effort suits fast conversational traffic on several Sonnet models. Effort (`output_config.effort` in the Messages API) determines how many tokens Claude spends on a response. On Claude Sonnet 5 and Claude Sonnet 4.6, `low` is the level for high-volume or latency-sensitive workloads, namely chat and non-coding use cases where faster turnaround is the priority. Claude Sonnet 5.5 has two candidate starting points for chat and other latency-sensitive work: `medium` or `low`.